**Exit code 1 from an untrusted plugin directory**

A plugin eval that ends with exit code 1 in a non-interactive setting may have needed a trust decision that nobody could give. If the plugin directory is untrusted and either stdin or stdout is something other than a terminal, or `--json` was passed, Claude Code has no way to show `Trust this plugin directory?`, so `claude plugin eval` (v2.1.269 and later) quits. Passing `--trust-plugin` avoids the question, but it's meant only for a plugin you'd run on your own machine.